**Q: Do regular Users on Claude Team or Enterprise get projects, or only admins?**

Regular Users get them. On Claude Team and Enterprise plans, all four built-in roles (User, Admin, Owner and Primary Owner) can use projects, and all four can create and modify chats. The same holds for the new version of projects, which is in beta, with one condition: it has to be turned on first. Once it is on, a User can work with it just as an Admin, Owner or Primary Owner can. Turning on the new version of projects (beta) is a separate permission, held only by Owners and the Primary Owner.